Jared Sires became product manager of Anthropic's go-to-market (GTM) team after building CLAFTS, a Gmail application that drafts customer replies with the Claude API. As Anthropic described it on June 5, 2026, the role focuses exclusively on identifying problems in how the company's sales organization operates and building Claude-powered solutions to fix them. In it he has built tools that automate customer communications, research customer backgrounds before calls, and generate follow-up emails from meeting transcripts.